**Once I link Benchling to Claude, what can it actually see?**

Three kinds of material become available after you connect the Benchling connector: your electronic lab notebooks, your experimental protocols, and your study data. Claude draws on them when you ask it to summarize study designs, compare experiments, or compile a report, and it can retrieve from multiple notebook entries and sources for a single request. This access begins once you have added the connector under Customize → Connectors and signed in with your Benchling account.